A graduate student in ecology is plotting bird counts for five habitats in Python. He has been picking colors by eye and asks whether a ready-made set exists that colorblind readers of his thesis can tell apart.

One does. The data-visualization skill in Anthropic's Data Analyst plugin, which guides Claude in making charts with matplotlib, seaborn and plotly, recommends seaborn's colorblind-friendly palette. A palette is the set of colors assigned to the data, and this one comes from a single call:

```python
import seaborn as sns

sns.color_palette("colorblind")
```

The palette covers only part of the job. The skill also says never to rely on color alone to distinguish data series, so the student should add line styles, pattern fills or direct labels. His five habitats fit within the skill's limit for categorical data, which is a maximum of 6-8 distinct hues before a chart gets confusing.